**Unreadable custom CA certificates in Claude Code**

A custom certificate authority (CA) file with unreadable content is handled in one of two ways by Claude Code, and each way produces a message. If some certificates are fully readable, those alone are used: `Claude Code used only the certificates that it could read in full from the NODE_EXTRA_CA_CERTS file`. If none is readable, the whole file is skipped: `Claude Code ignored all of the NODE_EXTRA_CA_CERTS file: it holds no certificate that Claude Code can read`. The file concerned is the one given by `NODE_EXTRA_CA_CERTS`.